Sales teams that want Claude to help locate leads from hiring and funding signals, add details to contact records, and manage multi-step email outreach can find a connector for that work in the Claude marketplace. The connector is Apollo.io. According to its marketplace entry, Apollo is "a B2B sales intelligence and sales engagement platform connected to Claude."